Five directories sit directly at the plugin root in the `code-quality` sample, the standard plugin example from plugin-dev's plugin-structure skill in the anthropics/claude-plugins-official repository: `commands/`, `agents/`, `skills/`, `hooks/` and `scripts/`. None of them is nested under the hidden `.claude-plugin/` folder. That folder is where the example keeps the Claude Code plugin's manifest, so the manifest's path relative to the root is `.claude-plugin/plugin.json`.